Having moved her real-estate listing agent to Claude Opus 4.7, Aisha asks whether she should keep sending the small 720p screenshots she used before. Anthropic's May 2026 guide to computer and browser use gives Opus 4.7 its own starting point: 1080p. Anthropic says 1080p brings a meaningful quality lift over 720p on this model and offers a good balance between token use and performance. The size fits because Opus 4.7's API limits are a 2576-pixel long edge and 3.75 megapixels in total, and a 1920x1080 image holds about 2.07 megapixels. Aisha should resize screenshots to 1080p and set `display_width_px` and `display_height_px`, the values that define the click coordinate space, to match. The advice is specific to Opus 4.7, since 1920x1080 exceeds the limits of the Claude 4.6 family.